Claude Opus 5.5 has `medium` as its default effort, which sets it apart from three other models in Anthropic's internal agentic-coding benchmark of 370 repository tasks. Claude Sonnet 5.5 and Claude Fable 5.1 both default to `high`, and Claude Fable 5.2 defaults to `high` on the Messages API. Effort is a level a developer can choose for each request on the Claude Platform, exchanging cost for intelligence, so a result labeled "default" refers to a different level depending on the model.